`CMA_FILES__STORE__BACKEND`, or `files.store.backend` in the YAML settings file, selects the file store of a self-hosted Claude Managed Agents server, meaning the place where the contents of files are kept. There is no default, and the Files API stays off as long as the setting is absent. It takes one of four values. `azure`, `gcs`, and `s3` each require `store.backend: postgres`. The remaining value, `directory`, is meant for servers on one host.